Pinning the model, system prompt and tool list is not the whole job of keeping a cached Claude API conversation stable. Six further settings affect the prompt and should not vary between turns: `tool_choice`, `thinking`, `context_management`, `output_config`, `output_format` and the active `anthropic-beta` headers. An app that toggles `tool_choice` for one turn, with `model`, `system` and `tools` unchanged, does not get a `*_changed` type naming that parameter. Cache diagnostics instead returns `unavailable` as the `cache_miss_reason` type.